A ceiling of 25000 characters keeps MCP tool responses from becoming overwhelming, according to the Node/TypeScript guide in Anthropic's mcp-builder skill. The guide is written for projects already on v1 of `@modelcontextprotocol/sdk`, and new servers are pointed to its v2 counterpart. The number is exported at module level from `constants.ts` under the name `CHARACTER_LIMIT`.

```typescript
export const CHARACTER_LIMIT = 25000;
```